A portfolio manager once received a preview whose title named one quarter while its tables named another. Before trying an AI-generated version, he wants to know how the period label is chosen and kept consistent.

The Fiscal Quarter Rule of the `earnings-preview-single` skill covers this. The skill is part of the S&P Global plugin in Anthropic's `anthropics/financial-services` repository. It says to use the fiscal quarter and fiscal year exactly as stated in the earnings call name returned by `get_next_earnings_from_identifiers` or `get_earnings_from_identifiers`. That label goes verbatim into the report title, headers, tables and all references. The calendar date is not used, since many companies have non-standard fiscal years.

Some call names may not settle the matter. If the name is ambiguous, the skill says to cross-reference the period labels from `get_financial_line_item_from_identifiers`.